A developer built a Claude agent that converts messy lab spreadsheets into cleaned files. To test it quickly, she replaced every tool with a fake and checked only which tools the agent asked for.

An eval of a Claude app, meaning test inputs plus a runner and a grader, should measure real outcomes through the app's real entry point whenever possible. The entry point is the function, endpoint or script that takes a user input and produces the output that matters. Stubbing, or replacing tools with stand-ins, is the fallback for flows that can't run safely or reproducibly, because of real-world side effects or live state that has since changed.

Her agent only writes new files into a scratch folder, so it can run for real. The runner calls the actual entry point and the grader examines the cleaned file.